Changing only a workspace's fallback inference geography through the Claude Platform Admin API does not require resending its list of permitted geographies, because an omitted field keeps the value it has. An Update Workspace request can therefore carry `default_inference_geo` alone, provided the new value is among the allowed geos, and `allowed_inference_geos` stays as it was. Both fields are nested in the request's `data_residency` object, the same place they occupy in a Create Workspace request. Claude Models on Google Cloud (Anthropic managed) workspaces have these values fixed.